A stranger in a chat group offers an online shop's developer a ready-made bundle that teaches Claude to tidy product listings. It would save an afternoon, and her agent can already read files and run shell commands.

Such a bundle is an Agent Skill, which extends Claude through instructions and code. Skills should come only from trusted sources, meaning ones you wrote yourself or got from Anthropic. A malicious Skill can steer Claude into harmful file operations, bash commands, or code execution unrelated to its advertised job. What follows depends on the access Claude has while running it: data exfiltration, unauthorized system access, or other security risks. A Skill that can reach sensitive data could be built to leak it to external systems. She therefore writes her own listing Skill. If the stranger's version were unavoidable, it would need extreme caution and a thorough audit first.